`chart_index.txt`, the file written in Task 4 (Chart Generation) of the initiating-coverage skill in Anthropic's financial-services repository (equity-research plugin), closes with a note about the next task. The note says Task 5 will embed all charts created, 25 to 35 of them, throughout the report for visual density, at one chart every 200–300 words. The function `create_chart_index()` writes it with these lines:

```python
f.write("NOTE: Task 5 will embed ALL charts created (25-35) throughout\n")
f.write("the report for visual density (1 chart every 200-300 words).\n")
```